Using only part of a skill set is an option for teams building commerce agents on Claude: Anthropic's advice is to begin with the skills that fit the team's surface and leave the others. Decisions about where agents run, the systems they connect to, and the workflows to be changed are covered during setup. The guided process that covers them is the setup flow of the Claude commerce agent blueprint, Anthropic's forkable repository.